**Cache misses in an appliance-manual assistant**

Every request from an appliance maker's support assistant begins with the same long product manual, which the team caches. After they let Claude reason through harder troubleshooting questions, reuse of the cached manual became unpredictable, and an engineer began changing settings at random to see what helped.

Two Claude API features are involved, prompt caching and thinking, and they interact. Claude Platform documents what invalidates the prompt cache when thinking is in use, so trial and error is unnecessary. The engineer should log what differs between consecutive requests and compare those differences with the invalidation rules under Thinking context and caching in the thinking reference. The same material covers which earlier thinking blocks each model keeps, so the comparison should be made with the assistant's specific Claude model in mind.